Halfway through a long session, a research agent built on Managed Agents needs a new standing rule: the analyst now wants every finding written in British English. The developer looks for a way to edit the agent's `system` field while the session runs.

That field is fixed for the duration of a session. The Managed Agents route to a mid-conversation system instruction is an event: the developer sends a `system.message` event carrying the new rule. It takes effect for that turn and continues to apply to all later turns.

The mechanism differs by product. In the Messages API, the equivalent step is appending a message with `role` `"system"` to `messages` at the point where the instruction starts to apply. In Managed Agents it is the `system.message` event. Either way, the feature needs a model that supports mid-conversation system messages, such as claude-opus-5-6.